**Test plan: a parser for Claude's code execution results in Go**

*Component under test:* a function that walks `response.Content` from the Anthropic Go SDK and gathers stdout, exit codes and generated file ids. Content items are `ContentBlockUnion` values, and the function separates them with a type switch on `block.AsAny().(type)`.

**Case 1: ordinary success.** Input: a `BashCodeExecutionToolResultBlock` `b` whose `b.Content.Type` is `"bash_code_execution_result"`. Expected: stdout and `ReturnCode` are reported.

**Case 2: error variant.** Input: the same block type with another `Content.Type`. Expected: the parser reports `b.Content.ErrorCode`. This case proves that the type is checked first, which is required since `b.Content` is a union.

**Case 3: two generated files.** Input: a successful block with two entries in `b.Content.Content`. Expected: two `FileID` values, one per file Claude wrote.

**Case 4: the alternate block.** Input: a `CodeExecutionToolResultBlock` of type `"code_execution_result"`. Expected: the same report as case 1. The case matters because output can take this form whenever another tool in the request has code execution in its `AllowedCallers`, which is the default for `web_search_20260209` and later web search versions. A parser that knows only the bash block fails here by returning nothing.

**Case 5: encrypted output.** Input: a `CodeExecutionToolResultBlock` of type `"encrypted_code_execution_result"`. Expected: `Content.Stderr` and `Content.ReturnCode` are reported, and `Content.Stdout` is never read, as an encrypted result has none.

**Case 6: logging the call.** Input: a `ServerToolUseBlock`. Expected: the tool name and the raw JSON string of its input:

```go
case anthropic.ServerToolUseBlock:
    fmt.Println("tool:", b.Name, "input:", b.JSON.Input.Raw())
```